Billing for output in the Claude beta Messages API rests on one inclusive, authoritative total, the `output_tokens` field of `BetaUsage`. A developer may still want to see what that total is made of, for instance the share of billed output tokens that went to internal reasoning, which may have been summarized before it was returned. A read-only, per-category breakdown exists for that observability purpose. It is the `output_tokens_details` field, holding a `BetaOutputTokensDetails` object or null.

```
output_tokens_details: BetaOutputTokensDetails or null
```